**Questions and answers about connecting agents to BigQuery through Claude**

*Where is the BigQuery integration for Claude found?*
It is listed as "Google Cloud BigQuery" in the Claude marketplace on claude.com. The address is claude.com/marketplace/plugins/bigquery-connector, and the page offers an "Add to Claude" link.

*What does connecting agents to BigQuery accomplish?*
The marketplace listing says that it brings analytical data into agent workflows. In the listing's words, "By connecting your agents with BigQuery, you can provide actionable insights directly to them." The goal that it states for doing so is better business results, which is the listing's claim about the connector.

*How many tools does the connector provide?*
The Google Cloud BigQuery connector provides five tools. They are `list_dataset_ids`, `get_dataset_info`, `list_table_ids`, `get_table_info` and `execute_sql`.

*Which of those tools refer to datasets, and which refer to tables?*
Two names mention datasets: `list_dataset_ids` and `get_dataset_info`. Another two mention tables: `list_table_ids` and `get_table_info`. The remaining tool, `execute_sql`, mentions neither and comes last in the list.

*Does the listing explain how each tool is called?*
It does not. The five names appear under the heading "Tools" with no inputs, outputs or examples beside them.

*Who is meant to receive the insights?*
The agents are. The listing describes insights going directly to the agents that a user has connected with BigQuery.